Beatriz, an IT administrator at a software consultancy, circulated a memo listing what developers should and shouldn't let Claude Code do on company machines. Each developer now interprets it differently, and new hires never see it.

Claude Code offers a configured alternative to the memo. To control what Claude Code is allowed to do, an administrator sets permission rules in managed settings. Configuring permissions is one of the steps that follow choosing a deployment option: review the security settings and define what Claude Code can and cannot do in your environment.

Beatriz translates her memo into permission rules and places them in managed settings. Restricting which API providers a managed machine may use is a separate control, handled by the `allowedProviders` key in endpoint-managed settings on Claude Code v2.1.285 or later.